**I'm tired of courses where I watch videos and walk away with nothing. If I take the Claude Academy course for scientists, do I end up with anything I can actually use?**

Yes. Learners in AI Fluency for Scientists (beta) on Claude Academy build three things during the course. One is a workspace where Claude already knows your research, so you stop explaining it each time. Another is an agent, an AI that works toward a goal on its own, which finds the new papers in your field and reports to you every week. The third is a five-task benchmark that shows whether a newly released model is better at your particular work.